A cloud cost specialist at a retailer is preparing a budget review covering the last two months of Claude use. He needs two tables: how many tokens were consumed and how many dollars were spent, each split into categories rather than shown as one lump sum.

The Claude API's beta Organization analytics endpoints pair these up:

```
GET /v1/organizations/analytics/usage
GET /v1/organizations/analytics/cost
```

The first, Get Token Usage By Dimension, returns token usage across a date range, broken out by dimension. The second, Get Cost By Dimension, returns cost in USD across a date range, also broken out by dimension. A dimension here is the category the figures are divided by. Since both calls span a date range rather than a single day, the specialist can cover his two-month window with each.